**Q: I keep seeing "pre-built Agent Skills" mentioned for the Claude API. What do they actually add?**

A pre-built Agent Skill gives Claude specialized expertise for a particular kind of job, extending what it can do. The target tasks are things like creating documents, analyzing data, and processing files. "Pre-built" means Anthropic supplies the Skill in the Claude API, so you don't have to author it yourself.

As a concrete case, if your app needs to build or analyze a spreadsheet, the Excel Skill (`xlsx`) covers that. If it needs a slide deck, the PowerPoint Skill (`pptx`) covers creating and editing presentations. Word (`docx`) and PDF (`pdf`) Skills are available as well.